To mark each message as received, the Telegram plugin for Claude Code can have the bot put an emoji reaction on it as it arrives. The choice of emoji matters: Telegram allows only a fixed whitelist for reactions, 👀, 🎉, 🔥 and 👍 among them, and one that is not listed silently does nothing. The config key for this is `ackReaction`, set with `/telegram:access set ackReaction 👀` and switched off with `/telegram:access set ackReaction ""`.